**Q: One of our customers has had a user profile with us for a while, and now they want EFS. I assume I create a fresh profile for that?**

No new profile is needed. When you onboard an end customer to Enterprise Frontier Safeguards (EFS, in beta) on Claude Models on Google Cloud (Google managed) and they already have a user profile, you mark that existing profile as eligible.

A user profile is the per-customer record whose ID starts with `uprof_` and which you send on every request made for that customer. The standard onboarding call, which creates a profile and marks it eligible together, is meant for new end customers. Before sending EFS traffic, retrieve the profile and check that `programs.efs.status` is `active`.